At version 4.5, the Opus, Sonnet and Haiku system cards are three distinct documents, each giving Anthropic's detailed documentation of a single model:

- Claude Opus 4.5 System Card: https://www.anthropic.com/claude-opus-4-5-system-card
- Claude Sonnet 4.5 System Card: https://www.anthropic.com/claude-sonnet-4-5-system-card
- Claude Haiku 4.5 System Card: https://www.anthropic.com/claude-haiku-4-5-system-card

The three URLs differ only in the family name that follows `claude-`.